**Which events go back and forth when my backend makes an authenticated call for the agent?**

*I'm new to custom tools in Claude Managed Agents. Do I have to host a callback URL that Anthropic can reach?*

No callback URL is needed, because the whole exchange runs over the authenticated event stream you already use for the session.

1. The agent emits an `agent.custom_tool_use` event.
2. Your orchestrator reads the event's `evaluated_permission` and proceeds only if the call is allowed.
3. The orchestrator makes the authenticated request with the credential it already holds.
4. It sends the outcome back as a `user.custom_tool_result` event on the same stream.

You expose no public endpoint, and the secret never reaches the sandbox. This pattern suits cases where vault credentials don't fit, such as environment-variable secrets on self-hosted sandboxes.